**Q: Total beginner question: how would an MCP client keep checking on a task, and how does it know how long to wait between checks?**

SEP-1686 (Tasks, created 2025-10-20) shows a polling loop in non-normative TypeScript pseudocode written against the v1 SDKs:

```typescript
let task: Task;
do {
  task = await this.protocol.getTask(this.taskId);
  await onTaskStatus(task);
  await sleep(task.pollFrequency ?? DEFAULT_POLLING_INTERNAL);
} while (!task.isTerminal());

return await this.protocol.getTaskResult(this.taskId);
```

Each pass fetches the task with `getTask`, hands it to the `onTaskStatus` callback, and sleeps. The wait comes from the task's `pollFrequency`, a suggested polling interval in milliseconds, and falls back to a default interval when the task has none. Once the task is terminal, the loop ends and `getTaskResult` fetches the outcome. SEP-1686 is a historical record of the experimental tasks feature in the `2025-11-25` Model Context Protocol specification.